**Q: What goes into the misconception notes of a differentiated ELA teacher plan?**

Under rule R5 of the ELA reference in Anthropic's `k12-lesson-differentiation` skill, the teacher plan carries per-level misconception or common error notes with three parts:

- the common errors specific to each tier (below, at and above level),
- a teacher prompt,
- a signal for pulling a small group.

The kind of error depends on the strand. Notes for reading cover comprehension errors, while notes for writing cover craft or structure errors. These notes belong in the teacher plan, and they are one of the four elements R5 requires in every differentiated lesson, alongside the formative check, the anchor activity and flexible-grouping language.